Olu inherited a Claude Code plugin whose validation script has grown into a long chain of shell conditions. Every unusual case adds another branch, and her teammates avoid touching it. She asks whether another approach would be easier to live with.

The hook-development skill in the plugin-dev toolkit recommends prompt-based hooks, which are hooks with `"type": "prompt"` where a language model evaluates written instructions. The skill claims four benefits for them. Decisions are context-aware and rest on natural language reasoning. The evaluation logic is flexible and needs no bash scripting. Edge cases are handled better. The hooks are easier to maintain and extend. For Olu, a change of criteria would mean editing the `prompt` text. The skill lists Stop, SubagentStop, UserPromptSubmit and PreToolUse as the supported events.